The `/kb-article` skill in Anthropic's customer-support plugin lists five elements that every knowledge base article should include. The title is clear and searchable and describes the outcome or problem without internal jargon. The overview takes 1-2 sentences to explain what the article covers and who it's for. The body is structured to suit the article type. Related articles are linked, and metadata records category, tags, audience, and last updated date.